In a home-automation troubleshooting app, a counter tracks how many tool-calling steps pass without a word to the homeowner. The developer copied a request that sets `"display": "omitted"` and wonders whether the counter can be trusted.

It can't. On the Claude API, the `display` field of the `thinking` parameter determines what thinking blocks contain. Under `"omitted"`, every one of them is empty, so a tally that looks at thinking text comes out wrong. Under `"updates"`, any `thinking` block with text is a progress update, which the app can print and count as Claude having spoken. In the Python SDK:

```python
thinking={"type": "adaptive", "display": "updates"},
```

```python
case "thinking" if block.thinking:
    print(f"[update] {block.thinking}")
    spoke = True
```

Progress updates are in beta, so the request to `client.beta.messages.create` lists `thinking-display-updates-2026-08-18` in `betas`.